A cardiologist at a teaching hospital has an idea for a new heart monitoring patch and needs a first written plan for testing it in patients. She has never drafted one from a blank page.

The clinical-trial-protocol-skill, in Anthropic's GitHub repository anthropics/healthcare at `plugins/healthcare/skills/clinical-trial-protocol/SKILL.md`, generates clinical trial protocols for medical devices or drugs. It uses a modular, waypoint-based architecture: the work is split into separate steps, and results are saved as files called waypoints.

Its README limits what the draft can be. The protocols are preliminary and do not constitute official FDA or IRB determination or approval. They also do not substitute for professional biostatistician review, FDA Pre-Submission meetings or legal review. The cardiologist can use the output as a starting draft, and she still needs those reviews and meetings.